**What makes a Claude offering non-promptable**

On Claude Platform, an offering built on Claude is classified as either promptable or non-promptable, and each classification has its own requirements. The non-promptable classification depends on limits that the product enforces. A system prompt contributes, but it cannot earn the classification alone. The product also has to restrict what end customers can send, what they can see, or both.

The guardrails that supply those limits come in three groups:

1. **Guardrails that limit output** control what reaches the end customer. One example uses structured outputs, a Claude API feature that makes a response follow a schema. Claude returns values such as product IDs, your code looks them up, and the customer sees your own data in place of free text.
2. **Guardrails that limit instructions** control who directs Claude. You write every instruction yourself. End customers cannot change the system prompt, choose Claude's tools, or add "custom instructions," and these controls are not offered even as an option.
3. **Guardrails that keep limits working** cover screening, checking for workarounds, testing, monitoring and fixing gaps.

Consider a shopping site where a customer asks for hiking boots. Claude answers with product IDs, and the site renders the matching catalog entries. The developer wrote the prompt and selected the tools, and the customer has no setting that alters either. Output and instructions are both restricted by the product.

The classification lasts only while the limits hold. When you find a gap in a limit and cannot fix it promptly, treat the offering as promptable, which means meeting what a promptable offering requires.